**After reconnecting to a Managed Agents session with async tools, is skipping seen events enough?**

*I open a new stream, load the history only to collect IDs, and ignore everything in it. I figured the history needs no action.*

For a Claude Managed Agents (beta) session that uses async tools, the history needs one more look. It can contain tool calls that are still waiting for your answer, and your client must answer them when it reconnects. Collecting IDs prevents duplicate handling, but it doesn't respond to anything. Keep your order (open the stream, list the history, tail live events), and also go through the history and answer each call that is still outstanding.